An IT administrator at a design agency is writing an onboarding note about the tools that staff use with Model Context Protocol (MCP) servers. His draft calls Claude.ai "the MCP client", and a colleague flags the wording as imprecise without being able to say why.

MCP has separate terms for the two roles. The *host* is the application that users interact with, such as Claude.ai or an IDE. It manages the overall user experience and coordinates multiple MCP clients. The *clients* are protocol-level components that the host instantiates to enable server connections, and each one handles direct communication with a single server.

The corrected note reads: "Claude.ai is the host application. It creates and coordinates the MCP clients that connect to our MCP servers." The same sentence works for the developers' IDE, which is also a host.